# Worked Example: Creating and Validating an External Key Config with the Claude API

An administrator wants to add an external key config for her organization through the Claude API and then check it against her company's KMS (key management service).

She begins with Create External Key:

```
POST /v1/organizations/external_keys
```

The new external key config belongs to her organization, because the endpoint creates a config owned by the caller's organization.

Her second request is Validate External Key, with the config's ID in place of `{external_key_id}`:

```
POST /v1/organizations/external_keys/{external_key_id}/validate
```

This endpoint validates the external key config against the customer's KMS, which in her case is the one her company uses.

She also prepares for two error codes that the External Keys endpoints define for Anthropic's validation of a key. Both come with HTTP status 400, and both mean that the request was refused.

Should a request come back with `external_key_validation_timed_out`, Anthropic's validation of the External Key did not finish in time. Her response is to wait a moment and then send the same request again.

A result of `external_key_validation_failed` means something different: the External Key failed Anthropic's validation. In that case she reads the error message, which gives the reason for the failure when there is one. Since the status is 400 in both cases, she relies on the error code to decide between waiting to resend and reading the message.